The support-desk as-tool plan (`plan/PLAN.md`, 2026-10-09) in Anthropic's single-agent-loop-kit names three things that calling the `diagnostics` subagent as a tool does not fix. The subagent still has its own prompt, its own owner and its own evals. Each call still hands back a summary, and summaries lose detail. Each call is a nested model loop, which adds latency, and it still reads the whole 900-line log. The plan marks these to revisit, for example at the next model upgrade.